A university library runs research-assistant agents on a self-hosted Managed Agents server. For the first two weeks, nobody configured outgoing mail. Now that mail works, the systems librarian waits for a backlog of alerts about the risky sessions found earlier, and none arrive.

No backlog is coming. Risk detection never emails about sessions that a daily check found while the server had no `mail` settings, and adding those settings later doesn't change that. Flagged-session emails go out only when a daily check finds new high-risk sessions.

A related rule covers dismissals. Suppose the librarian dismisses a flagged session after reading it. Risk detection emails about that session only if a later review flags it again.

To confirm that the new `mail` settings deliver, she can send a test email instead of waiting for messages about those first two weeks.